**Q: My terminal closed during an Advantage+ run with the QuickDesign CLI. I just run `ad-creator wait` with the batch id, correct?**

Not quite. In the QuickDesign CLI's `ad-creator` group, `wait` is for a single ad job and takes a request id. Advantage+ batches, the runs that fan out 16 concepts, have their own commands that take a batch id.

For one ad job, `status <requestId>` is a one-shot check and `wait <requestId> [--timeout] [-o path]` resumes polling.

For a batch, `batch-status <batchId>` checks once, and `batch-wait <batchId> [--timeout] [-o dir]` resumes polling and downloads every completed concept to the directory. In your case, run:

```bash
quickdesign ad-creator batch-wait <batchId> -o ./ads
```